**Checking spend and tool health in one panel**

Two common questions about a Claude Managed Agents session are how its cumulative cost stands against the budget and how its tools performed. A chart answers the first, next to details and metadata, on the **Session** tab. Median duration, failures and call counts for each configured tool answer the second on the **Tools** tab, which also jumps to any call. Together with **Events**, **Resources** and **Threads**, they form the Inspector side panel, toggled with `d` in the Console session viewer that only Developers and Admins can use.